**Two different `screenshot` tools: which one was called?**

*I declared browser use next to computer use. Both have `screenshot` and `key`. How does my dispatcher tell them apart, and can I reuse coordinates between them?*

Read `toolset_name` on the `tool_use` block. Calls to the `computer_toolset_20260801` toolset carry `"toolset_name": "computer"`, and that field is what distinguishes members that share a name with the browser use toolset, such as `screenshot` or `key`.

Don't carry coordinates from one to the other. The two toolsets work independently, and each has its own coordinate frame. Declaring both in the same Claude API request is supported, with the browser use tool intended for tasks that stay inside webpages.